**Restoring trace context behind a proxy**

Pointing `ANTHROPIC_BASE_URL` at a proxy stops Claude Code's default passing of W3C trace context, so downstream services and commands don't learn which trace to join. If that proxy accepts headers it doesn't recognize, one setting brings propagation back for model requests, for `http` and `sse` MCP (Model Context Protocol) requests, and for local commands. It applies while Claude Code's beta tracing is active, and its name is `CLAUDE_CODE_PROPAGATE_TRACEPARENT`.

```bash
CLAUDE_CODE_PROPAGATE_TRACEPARENT=1 claude
```